**How to move an application off Claude Sonnet 4.5**

These steps follow the guidance in Anthropic's deprecation notice for Claude Sonnet 4.5, published in its changelog on September 30, 2026.

1. **Find out whether the application calls the model.** Search the code and configuration for the API model ID:

```
claude-sonnet-4-5-20250929
```

Any call to the Claude API that uses this ID is a call to Claude Sonnet 4.5.

2. **Check email as well.** Anthropic said that it contacts anyone affected by the retirement by email, so a message from Anthropic on this subject is a second sign that the change applies.

3. **Choose the replacement.** The model that Anthropic recommended in the notice is Claude Sonnet 5.5.

4. **Open the migration guide.** Anthropic pointed developers to its migration guide, which has a checklist for each starting model. The starting model is the one being moved away from, so an application in this position uses the checklist for Claude Sonnet 4.5.

5. **Finish before the deadline.** According to the notice, an application that still calls `claude-sonnet-4-5-20250929` has to change before November 30, 2026 to keep working. The wording is "before then", so the change belongs ahead of that date and not on or after it.